Allow join, warn, or block: these are the three outcomes of the UI gating decision that an app reaches before real-time media starts. The decision draws on a stream of diagnostic stats and on a final report. Both come from the Zoom Probe SDK, in the architecture described by the probe-sdk skill of the partner-built Zoom plugin in the anthropics/knowledge-work-plugins repository.